An organization hoping to offer a cyber product on Claude found one of two application types open when Anthropic made its changelog announcement. It could apply for a constrained product, meaning a defensive security offering whose customers neither direct the model nor see its raw output, for Defense Access and with data retention required. The other type had not opened: the Cyber Verification Program (CVP) was not yet taking applications for unconstrained products.